Keeping individuals and small groups of customers from being exposed in the results of a usage analysis takes more than a single protection. Anthropic therefore layers several, including automated verification of results and minimum thresholds for aggregation. These protections are applied by Clio, Anthropic's system for privacy-preserving data analysis, whenever it runs for research purposes or to study how the company's products are being used in aggregate.